**Trying to reproduce a bug at an exact commit with a Claude Managed Agents session. Am I stuck with whatever the default branch has?**

No. A `github_repository` resource takes an optional `checkout` field, and it accepts either a commit or a branch. Leave it out and you get the repository's default branch.

To pin a commit, pass its SHA:

```python
{
    "type": "github_repository",
    "url": "https://github.com/acme/api",
    "checkout": {"type": "commit", "sha": "..."},
}
```

To start on a branch instead, use `{"type": "branch", "name": "main"}` with your branch's name. Note that the two shapes use different keys: `sha` for a commit and `name` for a branch. In C# and Go the field is `Checkout`. Claude Managed Agents is in beta.